# Design note: certificates, the CA and added hosts in a Docker Compose tunnel correction

When a Claude Enterprise MCP tunnel on Docker Compose gets a corrected domain or ID, three things have to line up: the certificate authority (CA), the server certificate and each host's `.env`. This note covers how they are handled. Research preview tunnels need release 3.0.0 or later.

**Setup preserves an existing CA.** On installs where the setup component issues the server certificate, setup is rerun on the first host after the stored domain is removed. With a setup token for the correct tunnel, run this in the deployment directory and paste the token:

```bash
(
  printf 'Setup token: '; read -rs API_TOKEN; echo
  export API_TOKEN
  docker compose run --rm -T -e API_TOKEN setup </dev/null
)
```

Both the CA and the proxy's server certificate are written to `data/`, and a CA found there is retained. Look for `init completed successfully` at the end of the log.

**A revoked CA is replaced explicitly.** An Owner may find the install's CA fingerprint revoked under **Certificates** on the correct tunnel. In that case, replace the setup-created CA immediately. Write down the old fingerprint, since it is the one to use when comparing fingerprints and revoking credentials on the wrong tunnel.

**Added hosts follow the first host.** Apply the change on the first host, fix `.env` on the hosts added from it, store connect tokens for a new ID, and copy the new certificate over, which applies the change there.

**Self-supplied certificates differ.** With your own server certificate, an added host with a bad `.env` value goes on taking calls and failing them. Correct it, store a connect token for a new ID, and apply the change one host at a time.